One set of six level names explains the origin of several Claude settings in a connected Slack workspace: `default`, `slack_channel`, `slack_default`, `slack_grid_channel`, `slack_parent_channel` and `slack_workspace`. A Terraform author who knows them from `sources.guest_policy` meets the same six read-only attributes when tracing the model or the instruction text. In the Anthropic Terraform provider's `anthropic_beta_claude_tag_slack_workspace` data source, they are nested under `sources.model` and under `sources.instructions`, the latter being a list ordered broadest level first.

```
sources.guest_policy   (Attributes)
sources.instructions   (Attributes List)
sources.model          (Attributes)
```